**Why does `claude-opus-5` show up eight times in my September cost output? Do I need to dedupe?**

Those rows aren't duplicates. A Python call like this one to the beta Usage and Cost Analytics API returns eight rows per model:

```python
import anthropic

client = anthropic.Anthropic()

rows = client.beta.organization.analytics.cost.list(
    starting_at="2026-09-01T00:00:00Z",
    ending_at="2026-10-01T00:00:00Z",
    group_by=["model", "cost_type", "token_type"],
)
```

Five are `tokens` rows, one for each token type, and the other three are `web_search`, `code_execution`, and `session_usage`. Print `row.group.cost_type` and `row.group.token_type` beside the model to tell them apart. One row, for instance, has `group.model` `"claude-opus-5"`, `group.cost_type` `"tokens"`, and `group.token_type` `"cache_read_input_tokens"`, with its cost in cents in `row.cost.amount`.